**Q: How can a Zoom chatbot show labeled values, with a name paired to each piece of data, in the Zoom plugin's example?**

It uses a body element of `type: 'fields'`. The chatbot example in the partner-built Zoom plugin for Claude (anthropics/knowledge-work-plugins) provides `sendMessageWithFields`, which reads `title` and `fields` from its `options` argument. The title goes in `head`, and each field becomes an item with a `key` and a `value`. The helper hands the result to `sendChatbotMessage`, the function that posts content to Zoom:

```javascript
async function sendMessageWithFields(toJid, accountId, options) {
  const { title, fields } = options;

  return sendChatbotMessage(toJid, accountId, {
    head: {
      text: title
    },
    body: [
      {
        type: 'fields',
        items: fields.map(field => ({
          key: field.key,
          value: field.value
        }))
      }
    ]
  });
}
```